**Q: Am I right that Anthropic's pitch-deck skill treats template placeholders as instructions about content, not as a style to copy?**

That's correct. The pitch-deck skill in Anthropic's financial-services repository states the principle as "The placeholder tells you WHAT to create, not HOW to format it." It spells out four changes between the template and the populated slide. Colored instruction boxes are removed or reformatted. Text such as "[Insert data here]" gives way to actual data with clean formatting. Where the template describes what a table should contain, the output has an actual table object with rows and columns. Body text, which appears as light text on a colored background in the placeholder, becomes dark text on a light background.